`POST /v1/organizations/spend_limit_increase_requests/{id}/approve` in the Claude Enterprise Spend Limits API approves a member's request for a higher spend limit. It writes the same per-user spend limit row that `POST /v1/organizations/spend_limits` writes. The two calls differ in their effect on the request: setting a spend limit directly does not transition a pending request. To resolve a request, use the approve endpoint.